**Which role setting controls Claude Design in each place**

Where a member works with Claude Design decides which setting applies in a Claude Enterprise custom role. Access to the standalone product at claude.ai/design comes from the capability named Claude Design [standalone]. Making designs inside a conversation or the Artifacts tab comes from another capability, called Design, found under Artifacts. Switching off the standalone one therefore doesn't stop design creation in conversations. A member whose custom roles omit Design keeps the ability to open shared designs, comment on them, and use them.